**Q: What was Attention planning to build next?**

At the time of Anthropic's case study, Attention, the AI sales platform built on Claude, was expanding into a new generation of autonomous agents. These were meant to go beyond analysis and actively participate in sales workflows. Three activities were named: proactively scheduling meetings, researching prospects before calls, and helping reps practice objection handling through AI-powered role-play.

Stewart White, Attention's VP of Growth, tied the plans to Anthropic's progress, saying Attention would translate advancements in inference speed and context window size into wins for its customers. He added: "We view Anthropic as a core infrastructure partner in our mission to automate the sales stack."